Auditing a container, reviewing its tags, triggers and variables, building tracking changes in a workspace, and previewing are all Google Tag Manager (GTM) tasks that one skill in a Markifact plugin for Claude is meant to handle. This work on GTM goes through Markifact. The plugin is Google Tag Manager by Markifact, and the skill for these tasks is called google-tag-manager.